Three things are asked of anyone opening a pull request in Anthropic's anthropics/claude-code-playground repository: a description of the change in a sentence or two, the location of the entry (a path such as `claude-code/hooks/<name>/`), and a pass through a short checklist whose complete version is kept in `_template/PREFLIGHT.md`. These requests appear under the headings Summary, Directory and Pre-flight, in that order. The file that sets them out is `.github/pull_request_template.md`. The repository is maintained by Anthropic DevRel and is not accepting outside contributions yet.